**`agent.message` as an `event_deltas[]` value**

`agent.message`, passed in the `event_deltas[]` query parameter of the Stream Session Thread Events endpoint for Claude Managed Agents (beta) on Amazon Bedrock, makes the connection receive `content_delta` fragments of the agent's message while that message is being produced. The fragments are best-effort previews, and the final event, when it is produced, carries the complete content.

```
GET /anthropic/v1/sessions/{session_id}/threads/{thread_id}/stream?event_deltas[]=agent.message
```